`grant_required` is an `error.details.error_code` returned with a 400 error by the Admin API's External Storage attach request. External Storage is a bucket registered as customer-owned storage for Enterprise Frontier Safeguards (EFS), in beta, and Anthropic can approve it for your whole organization or for chosen workspaces. At attach, the code means that approval doesn't cover the workspace, and nothing changes. Registering and activating a bucket can return the same code. Those steps involve no workspace, so there the message concerns your organization's approval.